**Q: Quick check on the Zoom Video SDK for Windows: `onStreamingJoinStatusChanged` is about a viewer's join status for broadcast streaming, correct?**

Correct. It belongs to the broadcast streaming events of `IZoomVideoSDKDelegate`, the callback interface in the Windows Video SDK, and it is called when a viewer's join status changes. Its one parameter is a `ZoomVideoSDKStreamingJoinStatus` named `status`. The other callbacks in that group, `onStartBroadcastResponse`, `onStopBroadcastResponse` and `onGetBroadcastControlStatus`, report responses to broadcast requests, so this is the one to override for viewer join changes.

```cpp
void onStreamingJoinStatusChanged(ZoomVideoSDKStreamingJoinStatus status) override {
    // the viewer's join status changed
}
```